# Porting notes: session handling from Python to TypeScript in the Claude Agent SDK

*My Python app sends several prompts through one `ClaudeSDKClient`. What is the TypeScript class?*

There is none. TypeScript links standalone `query()` calls, imported from `@anthropic-ai/claude-agent-sdk`, through the `continue` option. A session is the stored conversation history. The first call below creates one, and the second resumes it with everything the first call learned:

```typescript
import { query } from "@anthropic-ai/claude-agent-sdk";

try {
  for await (const message of query({
    prompt: "Analyze the auth module",
    options: { allowedTools: ["Read", "Glob", "Grep"] }
  })) {
    if (message.type === "result" && message.subtype === "success") console.log(message.result);
  }
} catch (error) {
  console.error(`Session ended with an error: ${error}`);
}

for await (const message of query({
  prompt: "Now refactor it to use JWT",
  options: { continue: true, allowedTools: ["Read", "Edit", "Write", "Glob", "Grep"] }
})) {
  if (message.type === "result" && message.subtype === "success") console.log(message.result);
}
```

*How does the second call know which session to use?*

With `continue: true`, the SDK takes the most recent session in the current directory. No ID passes through your code.

*My Python code reads the session ID early from `SystemMessage.data`. Does that carry over?*

The timing carries over, but the location changes. Both languages provide the ID on the init `SystemMessage`, ahead of the result message. Python nests it in `data`, and TypeScript makes it a direct field of the message.

*Does recovery from limits work the same way?*

Yes. A run that finishes with `error_max_turns` or `error_max_budget_usd` can be resumed by session ID with a higher limit in either language. A single-shot `query()` yields that error result and then fails with an exception, so your Python `try`/`except` becomes a `try`/`catch` that has to handle the error before the resuming call is made.